Omitting `status` from a `tool_result` closes the call, even if the `content` text says that work continues. To keep a custom tool call open with async tools on the Messages API (Claude Opus 4.8 or newer, with the wait tool declared), the block has to include the field:

```json
{ "type": "tool_result", "tool_use_id": "toolu_01", "content": "Started job 12. The tests are still running.", "status": "running" }
```

A block with `status: "running"` is a running result. Every other `tool_result` block is a final result, and it ends the call.